**Claude Haiku 5.5 long context pricing on the Messages API**

Claude Haiku 5.5 on the Messages API has a price threshold at a prompt size of 100,000 tokens. Once the prompt passes it, every token of the request costs 5 times as much, including output tokens. Cache reads and cache writes from prompt caching count toward the 100,000. To stay below the threshold, compact a long conversation between tasks, before its prompt reaches that size.